A Server Card served over plain HTTP, with the wrong media type, or with a different `Cache-Control` earns only a warning from the MCP Inspector CLI's `server-card/check`. A card that doesn't expose its `ETag` to browsers fails a check, since browser clients then can't revalidate. Saving the report takes a shell redirect, because it prints to stdout and `--output` is rejected. A single failed check produces exit `15`, named `server_card_check_failed`.

```bash
mcp-inspector --cli --method server-card/check https://example.com/mcp/server-card > report.txt
```